Dmitri maintains an internal dashboard and wants it to hear about changes in Remote as they are sent, instead of asking over and over. He also wants to check that each incoming message really came from Remote.

Webhooks, which are event notifications delivered to an integration, do this job, and the Remote.com plugin for Claude covers them in its `remote-api-webhooks` skill. The skill is about receiving and verifying Remote.com webhooks. It is meant for subscribing to events, which uses this request:

```
POST /v1/webhook-callbacks
```

It also covers building the receiver that accepts the events and verifying the `X-Remote-Signature` HMAC, a keyed signature. Subscribing and building the receiver meet Dmitri's first wish, and the signature check meets his second.